"Aren't these the same thing?" asks a new developer at a museum network. She has been told to support the security and legal staff who look after the organization's Claude Enterprise deployment, and two tools keep coming up in their meetings.

The tools are Inference hooks and the Compliance API. Both serve security, legal, and compliance teams at Claude Enterprise organizations, and they differ in three ways:

- **Timing.** Inference hooks act inline, before inference runs. The Compliance API acts after the fact.
- **Job.** Inference hooks allow or deny each governed request and covered file in real time. The Compliance API retrieves activity, chats, files, projects, session transcripts, and users for audit and export.
- **Caller.** For hooks, Anthropic calls the organization's AI security server, an HTTPS service that returns verdicts. For the Compliance API, her code calls Anthropic's API.